**When I promote an added Docker Compose host in a Claude Enterprise MCP tunnel, do I copy over the whole `data/` folder?**

Everything but `connect-token`. This promotion is needed in one case only: you are removing the first host (the one set up first) and keeping added hosts that use its certificate. Otherwise, skip it. Copy the rest of `data/` from the first host to the added host you chose, preserving owner and mode. Get rid of any copy made for the transfer, though your backup of `data/` stays. Next, move the daily renewal onto that host, and finish by creating both containers again there. That host is now the first host. Confirm that the certificate authority (CA) is on it before you later delete `data/` from the departing host.